A developer building a research assistant for a property-management firm notices that some requests take far longer than others. The slow ones show long reasoning, wordy replies and many tool calls, and she is looking for one setting that touches all three.

On the Claude API, that setting is effort. Effort sets how many tokens a Claude model spends, and the spending covers thinking, text and tool calls. The proportions among those three differ by model, so a level change that mostly trims thinking on one model may fall differently on another.

Her assistant runs as an agent loop, calling the model repeatedly as tools return results. In a loop, the effort level usually changes the number of calls as well as the length of each one. She should therefore test several levels on her eval, a scored set of representative tasks, and watch both tokens and calls per task.